Twelve account managers at a staffing agency all start from the same proposal template, and each one has altered it a little. Their director suspects that some versions do better than others and wants the whole team to gain from whatever works. Docfarm, a plugin in the Claude marketplace for hosting and tracking documents, makes a claim that bears on this. Its listing says, "Over time, your docs learn from what works." By Docfarm's account, the system identifies winning content, benchmarks it across the organization, and suggests higher-performing versions of existing templates. The director should note two conditions in that claim. It describes something that happens over time, and what it produces is suggestions based on templates the organization already has.